**Post the message, then subscribe to the replies: is that the right sequence for Claude Managed Agents in C#?** *That's how I'd do it with a job queue.*

Reverse the first two steps. A Claude Managed Agents (beta) event stream carries only what happens after it opens, so events produced between your send and a late subscription won't be on it. Open the stream through `WithRawResponse`, send the user message second, and read third:

```csharp
var events = client.Beta.Sessions.Events;

using var stream = await events.WithRawResponse.StreamStreaming(session.ID);

await events.Send(session.ID, new()
{
    Events =
    [
        new BetaManagedAgentsUserMessageEventParams
        {
            Content = [new BetaManagedAgentsTextBlock { Text = "List the failing tests" }],
        },
    ],
});

await foreach (var e in stream.Enumerate())
{
    // switch on e.Value
}
```

The event types come from `Anthropic.Models.Beta.Sessions.Events`.